**`BetaAbstractBrowserToolset20260801` and untrusted pages**

`BetaAbstractBrowserToolset20260801` is the beta base class in Anthropic's Python and TypeScript SDKs that connects Claude's browser use tool to a driver, the code that operates the browser. With any supported model, such as `claude-opus-5-6`, the next action depends on the pages Claude has read. That gives page content influence over the browser. A page, or text injected into it, can attempt three kinds of harm: reaching internal services, pulling files off the host, and triggering actions with real effects. An agent built on this class needs safety measures for that reason.